# Overheard at onboarding: a new platform engineer asks about CMEK

**Tomás:** The Claude Console says **Connected** beside our Azure Key Vault key. Is the customer-managed encryption key setup finished?

**Ingrid:** One step is left. On Claude Platform, CMEK goes in three stages: the key joins the organization's list, it gets verified, and then someone attaches it to a workspace. Claude Enterprise works differently, because there a single key applies to the entire organization and no second key can be added.

**Tomás:** I picked the workspace on the Data retention page, and I see no **Encryption key** setting.

**Ingrid:** Our organization has legacy zero data retention, or Legacy ZDR. In that case, select **Standard data retention** once the workspace is chosen, and the setting appears. After **Save**, you also have to click **Accept** on the data retention terms.

**Tomás:** Can I attach it to see what happens, then take it off?

**Ingrid:** No. An attached key can't be removed or replaced, and the same is true of a key added to a Claude Enterprise organization. If the key ever gets deleted, Anthropic has no way to recover the data under it.

**Tomás:** How would I know that Anthropic is really using the key?

**Ingrid:** Read the cloud provider's audit log. When the key has taken effect, Anthropic's calls to it are listed there. On Azure, the vault needs a diagnostic setting for the `AuditEvent` category, or nothing is recorded.

**Tomás:** Do we have to click through the Console every time?

**Ingrid:** On Claude Platform, the Admin API lets us script both adding the key and attaching it.